Before a first call to the Claude Tag API, which is in beta and open only to Claude Enterprise organizations, check two things about your key. Does it belong to the whole organization as an Enterprise Admin API key? If not, ask the primary owner for one, because the API will answer `403` `organization_level_scoped_api_key_required`. Does it hold the scope that the endpoint requires? Changing something takes `write:claude_tag`, and reading takes `read:claude_tag`. When the required scope is absent, the `403` carries the code `api_key_scope_missing` instead.